**Q: Apple's App Store Review Guidelines are famous enough. Can the product-legal launch review treat them as settled?**

It cannot. The launch-review skill in Anthropic's claude-for-legal repository forbids `[settled]`, its tag for stable references, on any platform policy. Its reason is that these policies change without notice and the model's snapshot is almost always stale. Platform rules cited without fetching the live page get the tag `[platform policy — verify against live docs]`. The skill's examples are Apple App Store Review Guidelines, Google Play policies, Meta / Snap / TikTok creator rules, ESRB / PEGI descriptors, card-network rules and app-store in-app-purchase policies. If the launch hinges on a platform rule, Claude is told to fetch the current policy page in-session before relying on it.